**Q: `claude attach` used to bail out on me with `job not found` or `still starting` right after things started up. Is that still expected?**

Not since Claude Code v2.1.210. `claude attach <id>` connects your terminal to a background session, a full Claude Code conversation that keeps running without a terminal attached. In v2.1.210 the command was changed to wait while the background service is starting or reconnecting, instead of failing with a `job not found` or `still starting` error.

That release changed two related cases. A session that finished during the attach began to be reported as exited, and a terminal resize made during a slow attach began to be applied once the attach completes. Background sessions are managed in agent view (`claude agents`), which is in research preview.